An orchard irrigation agent reads soil sensors with tools, and after each reading the app tells Claude how much of the day's water allowance is left. The team prefers to ship without beta headers, and its current habit of erasing the previous note before adding a new one causes cache misses.

The turn-scoped system message on the Claude API, marked `clear_at: "next_user_message"`, sits behind the `mid-conversation-system-clear-at-2026-08-21` beta, but reminders can preserve the prompt cache without it. In the user message that returns the sensor data, place the reminder as a text block after the `tool_result` blocks:

```json
{"type": "text", "text": "Water allowance remaining today: 1,200 liters."}
```

Keep every earlier copy in the conversation. Caching is a prefix match, so appending a new note leaves the cached history intact, while deleting an old one invalidates everything after it.